**Q: What wakes Claude Code Action up?**

Claude Code Action's trigger detection listens for two kinds of event. One is a comment that contains the trigger phrase, the text that tells the action to start. The default trigger phrase is `@claude`, so a comment like this one qualifies:

```
@claude can you explain what this change does?
```

The other is the assignment of an issue to a specific user. Trigger detection is the first step in how the action works, and it comes before Claude gathers context from the pull request or issue.